`label=cma-server.sandbox` is the `docker ps` filter that lists sandbox containers in the self-hosted Claude Managed Agents Compose stack for development. It helps separate the two documented reasons for a tool call that never finishes. A list of 10 containers means that the workers are running but every one of them is taken. The other reason is that no worker is polling the environment at all, which you investigate in the workers' log.

```bash
docker ps --filter label=cma-server.sandbox   # 10 containers: all workers taken
docker compose logs sandbox                   # workers' log
```